**`configs` and the size of the browser toolset**

`configs` is the field of the `browser_toolset_20260801` entry that adjusts individual member tools: its keys are member names, and each value accepts `enabled` or `defer_loading`. Disabling members through it lowers the input tokens that the browser use tool's definition adds to a Claude API request, though at least one member must stay enabled. Going the other way, enabling all four optional members adds about 880 tokens to the default overhead of about 6,600.